Two needs were met in the Claude API on November 1, 2024. Developers who wanted a Message's total token figure before sending it to Claude got token counting. Those who wanted to work with PDF files got PDF support, which at first applied to the new Claude Sonnet 3.5. Twelve days later, on November 13, 2024, every Claude Sonnet 3.5 model gained PDF support.